The `catalyst-calendar` skill in Anthropic's anthropics/financial-services repository color-codes events by impact level. Red marks high impact, yellow marks moderate impact and green marks routine events. The skill also gives an instruction for catalysts that have already happened: archive each one together with its actual outcome, a practice that it says "builds pattern recognition over time."